**A deep code review run in the cloud**

Someone who wants an in-depth review of their code from Claude Code, carried out by multiple agents and executed in a cloud sandbox, has a dedicated feature for that purpose. Its job is code review specifically, which sets it apart from an ordinary cloud session started for a general task. The name of this deep multi-agent review is Ultrareview.